Will Claude read every page of every guide before answering? A developer building an assistant for community theater stage managers asks this while preparing five long guides on cue sheets, prop lists, rehearsal calls, strike plans and programs.

Packaged as Agent Skills, the guides are not read in full at the start. A Skill is a folder whose `SKILL.md` file carries a name, a description and instructions. When a Messages API request to a supported model such as `claude-opus-5-6` lists Skills in `container` alongside the code execution tool, Claude begins with each Skill's name and description in the system prompt. It loads a Skill's complete instructions only when they are needed, such as the prop-list guide for a prop-list request.

Each description should therefore state plainly what its guide covers. Listing Skills that will go unused still affects performance and is best avoided.